**Q: Our Managed Agents agent has `inference_geo` pinned. I figured that sticks even when a session swaps the model. Is that correct?**

No. The inference geo pin, which fixes the geography serving model requests, is part of the `model` object. In Claude Managed Agents (beta), a `model` override in `agent_with_overrides` replaces that object in full for the session, which leaves two outcomes:

- Including `inference_geo` in the override pins the geography for the session's model requests.
- Omitting it clears the agent's pin, and the session follows the workspace's `default_inference_geo`.

To keep your pin while changing models, restate it, as in `{"id": "claude-opus-5-6", "inference_geo": "us"}`. The overridden value is validated against the workspace's `allowed_inference_geos` when the session is created.